Live output from a single agent turn depends on listening before speaking. In Claude Managed Agents, a session's SSE (server-sent events) stream does not deliver anything that happened before it was opened, so a Java client that posts its prompt first can miss early events. The Anthropic Java SDK's beta API avoids this when the message is sent inside a `try` block whose resource comes from `streamStreaming(session.id())`.

```java
var prompt = EventSendParams.builder()
    .addEvent(BetaManagedAgentsUserMessageEventParams.builder()
        .addTextContent("Explain the build script")
        .build())
    .build();

try (var stream = client.beta().sessions().events().streamStreaming(session.id())) {
    client.beta().sessions().events().send(session.id(), prompt); // stream is already open
    // handle events
}
```